The monthly purchase cap on Claude usage bundles limits the discount, not access to Claude. After reaching the cap, you can still use usage credits, but any additional usage is billed at standard usage credit rates without a discount. The cap is $2000 in bundle value per month for Pro, Max, and Ultra plans and $3000 for Team plans. Bundles are usage credits pre-purchased at up to 30% off.